# Troubleshooting: first run of the Claude Academy MCP chatbot

This entry applies to the Python starter project `cli_project.zip` from the Claude Academy course "Claude with Google Cloud's Vertex AI", a command-line chatbot for learning the Model Context Protocol (MCP).

**Expected result.** Launching `main.py` brings up a chat prompt. A trivial question such as "what's 1+1?" serves as the test that the setup is correct.

**No chat prompt appears.** Check the terminal's location first, since the program is started from the project directory. Then check the command. With UV, the recommended option, it is:

```bash
uv run main.py
```

With standard Python it is:

```bash
python main.py
```

**The test question does not work.** Open the `.env` file in the project and look at the key. The project expects an Anthropic API key under the variable name `ANTHROPIC_API_KEY`, in this form:

```bash
ANTHROPIC_API_KEY="your-api-key-here"
```

The text between the quotation marks is a placeholder, and your own key has to replace it.

**Chat works, but the bot cannot read or update documents.** For the unmodified starter project, that is normal. What `cli_project.zip` ships with is basic chat with Claude. The MCP server capabilities and the document management features come later in the course, where they are added to the starter code to produce a document-aware chatbot. A working answer to "what's 1+1?" therefore verifies the setup, and the document features remain to be built.